**Am I right that `lib/` and `examples/` in anthropic-sdk-go are off limits to the code generator?**

Yes. Most of the Anthropic SDK for Go is produced by a generator, but the repository's CONTRIBUTING.md states that the generator will never modify the contents of the `lib/` and `examples/` directories.

For `examples/`, the guide adds that its files can be freely edited or added to, so contributors may change an existing example or write a new one there. The contrast is with generated code: manual changes to it persist between generations but may lead to merge conflicts with the generator's changes.